**Finding out which API keys still call an old Claude model**

*We have a dozen services and I've lost track of who uses what. Is there a way to see where a deprecated Claude model is still being called?*

Claude Console can give you an audit of your API usage:

1. Open the Usage page at https://platform.claude.com/spending/api-usage.
2. Click **Export**.
3. Review the downloaded CSV, which breaks usage down by API key and model.

Look for rows naming a deprecated model, meaning one that still works but is no longer recommended, such as `claude-opus-4-5-20251101`. The API key shown with that usage helps you locate the application responsible. With that list you can prioritize which services to update to newer models before the retirement date, after which their requests fail.